**Reloading a failed plugin marketplace without restarting the app**

There's no need to quit and reopen Claude Desktop on 3P after repairing a plugin marketplace that wouldn't load, for example after correcting a git setting on the device. When a marketplace fails, the app explains why in a banner on the **Plugins** page. Once the cause has been dealt with on that device, the marketplace's plugins appear on the page after a click on the banner's **Retry** button.